Olu inherits a repository from a departed teammate and tries to register a tool for the project in Claude Code with `claude mcp add --scope project`. The command stops before doing anything:

```text
Can't read .mcp.json: it isn't a regular file or is larger than 2097152 bytes. Fix or remove it, then run the command again.
```

`.mcp.json` is the project's MCP server file in the current directory. Commands that read it, such as `claude mcp add` or `claude mcp add-json` with `--scope project`, or `claude mcp remove`, exit with this error when that path isn't a regular file or when the file exceeds 2 MiB (2097152 bytes).

Olu checks what actually sits at `.mcp.json`. He can replace it with an ordinary JSON file in the project-scope format, or delete it, and then rerun the command.